An identity provider's registration form asks about a secret, a grant type and a redirect URI. For terminal access to a self-hosted Claude Managed Agents server, the answers are no client secret, the authorization code grant with PKCE, and `http://127.0.0.1/callback`. Some providers need another redirect URI, in which case developers add a matching `-listen` flag when they log in. An application registered this way is a native ("public") application, and it is the one that `cma-server-admin login` relies on.